# Decision guide: keep or turn off Allow Auto mode

This guide is for administrators of Claude Desktop on 3P with Amazon Bedrock. **Allow Auto mode** (`autoModeEnabled`) controls whether users have Auto mode, in which a safety check blocks risky actions. Sessions request that review from the model provider, and each such request describes the session with details such as folder paths and a user name. Claude Code's built-in fallback check ends on February 16, 2027, so decide before that date.

**Keep it on** if the provider reviews actions for the models your users need. Those sessions continue to work as before.

**Turn it off** in either of these cases:

- The provider doesn't review actions for a needed model by the cutoff. An action that needs a review and gets none waits for a user's approval or doesn't run.
- You rely on setting `CLAUDE_CODE_AUTO_MODE_SERVER` to `0` to stop Code sessions from sending session details to the provider. Once the built-in check ends, sessions ask for the review even with that value, so switch the setting off before the date.

Turning it off removes Auto mode from both the Claude tab and the Code tab, effective when each user quits and reopens the app.

**Know the limit of this switch.** In Claude Desktop 19.39161.1 or later, a Claude tab session in **Manual** mode asks the provider to review Claude's shell commands and the sub-agents Claude starts, even with `autoModeEnabled` set to `false`. Those requests also describe the session, and no Claude Desktop setting disables the review. On Claude 3 models (including 3.5 and 3.7), Claude Opus 4 and 4.1, and Claude Sonnet 4 and 4.5, the main conversation doesn't ask for it.